**Two questions, two parameters**

Should Claude reason in thinking blocks before replying? How much work should the complete reply receive? The Claude API answers these questions with separate controls. Mixing them up leads to one specific mistake, which is sending `adaptive` as though it were a level of work, when it is really a mode of thinking. The first question is settled by the `thinking` parameter, the home of adaptive mode. The second is settled by `effort`, which should never be given the value `adaptive`.